**Why the meal-planning bot hangs up mid-task**

In a meal-planning chat bot built in Go, the loop that follows a Claude Managed Agents session exits whenever the session goes quiet. Users who were about to be asked for approval see the conversation stop instead.

An idle session is not always a finished one. The idle event, `BetaManagedAgentsSessionStatusIdleEvent`, carries a stop reason, and `"requires_action"` means the session is waiting on the client. The loop ends only for other stop reasons:

```go
tail:
for stream.Next() {
    switch event := stream.Current().AsAny().(type) {
    case anthropic.BetaManagedAgentsSessionStatusIdleEvent:
        if event.StopReason.Type != "requires_action" {
            break tail
        }
    }
}
```

With `requires_action`, the bot keeps streaming. It answers each paused call at that call's own event, the one whose `EvaluatedPermission` is `anthropic.BetaManagedAgentsAgentEvaluatedPermissionAsk`, and not in the idle case.